**`BetaPluginOwnerType` and `BetaPluginReach`**

`BetaPluginOwnerType` and `BetaPluginReach` are two string types in the Claude platform's beta organization Plugins API, the endpoints under `/v1/organizations/plugins`:

```
BetaPluginOwnerType = "organization" or "user"
BetaPluginReach = "contained" or "privileged" or "remote"
```

The owner type has two possible values, matching the fact that a Plugin may belong to the organization or to a member. The reach type has three possible values.